Keeping existing scripts alive was the goal when, on January 7, 2027, Anthropic switched on an option for most Claude Console organizations whose API keys had lately done sensitive actions like inviting members. The option carries a second effect, since it gives those keys the power to manage admins too. Ask an admin to review it; it is the setting that lets API keys perform sensitive actions.